A beta Managed Agents deployment can be created, fetched, changed and archived from the Anthropic TypeScript SDK, and each of those calls hands back a `BetaManagedAgentsDeployment`. Listing deployments hands back `BetaManagedAgentsDeploymentsPageCursor` instead. A method for deleting a deployment is absent, though `archive` is available. All of these operations belong to `client.beta.deployments`, with `deploymentID` first when one deployment is targeted.

```
client.beta.deployments.create({ ...params })                  // POST /v1/deployments
client.beta.deployments.list({ ...params })                    // GET /v1/deployments
client.beta.deployments.retrieve(deploymentID, { ...params })  // GET /v1/deployments/{deployment_id}
client.beta.deployments.update(deploymentID, { ...params })    // POST /v1/deployments/{deployment_id}
client.beta.deployments.archive(deploymentID, { ...params })   // POST /v1/deployments/{deployment_id}/archive
```